**I've got the first page of my Message Batches. What do I send to get the next one, and how would I go back?**

The response already contains the cursors you need. For List Message Batches on the Claude API (`GET /v1/messages/batches`, in the beta API reference), `last_id` is the last ID in the `data` list and `first_id` is the first. To move forward, pass `last_id` as the `after_id` query parameter. To move back, pass `first_id` as `before_id`. With those two values saved in shell variables:

```bash
# next page
curl "https://api.anthropic.com/v1/messages/batches?after_id=$LAST_ID" \
    -H 'anthropic-version: 2026-10-21' \
    -H "Authorization: Bearer $ANTHROPIC_API_KEY"

# previous page
curl "https://api.anthropic.com/v1/messages/batches?before_id=$FIRST_ID" \
    -H 'anthropic-version: 2026-10-21' \
    -H "Authorization: Bearer $ANTHROPIC_API_KEY"
```

The pairs cross over: last goes with after, and first goes with before.